**The server starts cleanly but ignores its configuration**

A plant nursery's care-advice agent behaves like a fresh install after an upgrade. None of the team's tuned settings apply, and nothing warned them. Earlier, the script that records database names had failed once.

That failure is the clue. In self-hosted Claude Managed Agents on Docker Compose, the settings file is `compose.config.yaml`, and a server that lacks it runs on default settings without any warning. When `keep-names.sh` (the script that records database and volume names in `.env`) failed or didn't run the first time, the settings file needs its own copy step. From the old Compose directory, run this with the new Compose directory's full path:

```bash
cp compose.config.yaml "<new-directory>/"
```

The copy overwrites the new directory's file, so any edits made there for the new release have to be redone afterward.